Dmitri is sizing disks for a batch of small Ubuntu thin clients at a control center. On a pilot machine, he notices that free space dropped during a Claude Desktop update and that part of it hasn't come back hours later.

The pilot runs the offline package of Claude Desktop on third-party (3P), the Linux `.deb` that includes the Claude CLI binary and the VM workspace bundle. An update of that package needs 6 GB free on each device, so Dmitri reserves that much in his disk plan.

The space that seems lost has a simple cause if an operator left Claude Desktop running. When the app is open during the update, about 2.5 GB of the 6 GB stays in use until the app restarts. Restarting Claude Desktop on the pilot machine releases it.